`Promise.all` is one means of executing several tool calls from a single Claude API turn concurrently, and `asyncio.gather` is another. Either fits a response with multiple `tool_use` blocks, the requests through which Claude asks an application to run tools. The gain is lower latency. Running calls this way is usually safe when the operations are independent of each other and read-only. Batched member calls of the computer use tool and the browser use tool are excluded, since those run sequentially.